Victor Hunt, CEO of Zingage, described the emotional side of home care coordination in Anthropic's case study on his company, an AI agent platform built on Claude. "Caregivers calling out are often stressed, embarrassed, or dealing with a genuine emergency, and clients' family members are scared," Hunt said. His conclusion was that the AI "has to meet people where they are emotionally, not just process a transaction."